Six tools come with the Malwarebytes plugin for Claude, and every name begins with the prefix `reputation-`:

```
reputation-check_link
reputation-check_phone
reputation-check_email
reputation-whois
reputation-report
reputation-scan_all
```

The plugin is the Claude marketplace entry that checks links, emails, phone numbers and domains against Malwarebytes threat intelligence and lets users report suspicious indicators back to Malwarebytes.